One input on Mei-Ling's library catalogue tool should take only one of two fixed words. She also wants a sensible value when the caller leaves it out, and a short note explaining what the field is for.

For MCP servers that already use v1 of `@modelcontextprotocol/sdk`, the mcp-builder skill in anthropics/skills has a Node/TypeScript guide that validates input with the Zod library. Its pattern for a fixed set of choices is to define a TypeScript enum and pass it to `z.nativeEnum(...)`. Chaining `.default(...)` supplies the fallback value, and `.describe(...)` documents the field:

```typescript
enum ResponseFormat {
  MARKDOWN = "markdown",
  JSON = "json"
}

const SearchSchema = z.object({
  response_format: z.nativeEnum(ResponseFormat)
    .default(ResponseFormat.MARKDOWN)
    .describe("Output format")
});
```

Here the accepted values are `"markdown"` and `"json"`, and an omitted field becomes `"markdown"`. The guide applies only to existing v1 projects; new servers should follow the v2 guide.